`/setup` and `/status` are two commands in the Adspirer Search Ads plugin for Claude. `/setup` connects Google Ads and Microsoft Advertising to Adspirer, lets the user choose which accounts to work on, and gives a first look at what is running. `/status` reports which Google Ads and Microsoft Advertising accounts are connected and active, along with how much of the user's plan usage is left.